Which view should you open to follow a Claude Managed Agents (beta) multiagent session? For the detail of a single agent's activity, look at that agent's session thread. For a condensed picture of all threads, with subagents' starts, ends and blocking events like tool permission requests but without their complete activity, read `/v1/sessions/{session_id}/events/stream`. That session-level event stream is what the platform calls the primary thread.